A concert-ticketing agent on the Claude API answers seating questions all day and occasionally cancels a booking, which cannot be undone once the seats are resold. In the latest eval it cancelled two wrong bookings, but the headline score hardly changed because hundreds of simple questions went well.

The issue is aggregation, the way per-case results combine into one figure, and it has to match the question being asked. The mean is right for typical-case quality, such as how good the seating answers usually are. For rare high-stakes behaviours, such as data deletion or irreversible actions, easy cases dilute a mean.

Keep the mean for the everyday answers. Aggregate the cancellation behaviour with fail-on-any, where a single wrong cancellation fails the check, or report the worst case.